**Promoting a side measurement into the eval record**

Partway through tuning a Claude-powered app against a fixed eval, a quick script may produce a measurement that favors a different variant than the current leader. At that point the `/claude-api hillclimb` loop stops and holds its recommendation. The measurement first becomes part of the runner's grader, which puts it on every result row. Variants that already ran are graded again in place for a like-for-like comparison, and both the report and the status table are rebuilt. The new measurement also needs a declaration, which belongs under `metrics` in `_state.json`.